On Monday morning, mechanics at a bike-share company find that a repair-manual plugin changed over the weekend. Three scripts can write to the company's Claude Enterprise organization through the Plugins API, each with its own key, and none of them keeps logs.

The record already exists on the organization's Compliance API Activity Feed. Writes made through the Plugins API are logged there and attributed to the API key that sent them, shown as an `api_actor` carrying the key's `apikey_` ID. The developer queries the feed for the weekend's plugin events and matches that ID to the script holding the key.

One gap matters when reading the results. A write that changes no field or setting records nothing, so a script that re-sent a value the plugin already had leaves no event, even though its request went out.